**How would you enforce a per-conversation advisor allowance?**

*Terse version: `max_uses` is per turn, I want per conversation.*

Do it client-side, because Claude's advisor tool (beta, Messages API) has no conversation-level cap. Keep a counter of advisor calls, and at your ceiling take the advisor out of the `tools` array. Existing `advisor_tool_result` blocks can remain in the message history, provided you keep sending the `advisor-tool-2026-03-01` header. Wait until no advisor call is pending before removing it. Check for thinking blocks as well: removal invalidates them, so the request can get a 400 error unless `thinking.block_binding.prefix_mismatch_behavior` is `"drop_block"`. That beta setting needs the `thinking-binding-controls-2026-08-01` header and belongs on the removal request and every later one.